Availability of client-side fallback, the middleware that retries refused Claude requests on listed models, spans seven SDKs: Python, TypeScript, C#, Go, Java, PHP and Ruby. Its status is beta on every supported platform. Those platforms are the Claude API, Amazon Bedrock, Amazon Bedrock (bedrock-runtime), Claude Platform on AWS, Claude Models on Google Cloud in both Anthropic managed and Google managed forms, and Microsoft Foundry.